To help florists complete supplier paperwork, a developer is building an assistant on `claude-fable-5-2` and is tempted to merge all PDF guidance into one long file, for fear that a separate forms guide would never be opened.

Agent Skills make the merge unnecessary. A Skill's main file, `SKILL.md`, can point to other bundled files, and Claude follows the pointer when the task needs it. Suppose a florist attaches `/mnt/uploads/order_form.pdf` and writes, "Fill out this PDF based on what you know about me". `claude-fable-5-2` triggers the PDF Skill with one Bash call, then follows the reference to the forms guide with a second:

```bash
cat /mnt/skills/pdf/SKILL.md
cat /mnt/skills/pdf/forms.md
```

Each call returns that file's contents as a tool result. Until `forms.md` is read it costs no tokens. Through the Claude API, Skills need the code execution tool.